# Office hours: "My Claude Sonnet 5.5 agent keeps asking permission"

**Developer:** I moved our refactoring agent from Claude Sonnet 5 to Claude Sonnet 5.5. It finishes step one of four, then asks whether to go on. Must I rewrite the prompt?

**Mentor:** Probably not. Claude Sonnet 5 prompts should perform well unchanged, and that model's prompting patterns are still a reasonable base. Which effort level are you on?

**Developer:** `low`, to keep the thinking short.

**Mentor:** That fits. On long agentic tasks at `low` and `medium`, Claude Sonnet 5.5 is likelier to check in early. It may confirm a plan or ask something it could work out itself. At `low` it can also skip verifying a change. For agentic coding and multistep tool use, begin at `medium` when the task is well specified, and use `high` for harder or longer ones. Raising effort is the first thing to try.

**Developer:** And if I keep the level?

**Mentor:** Put this in the system prompt:

```text
Keep working until everything the user asked for is done, and only stop to ask when you can't go on without the user or before a risky step.

When the work the user asked for is done and checked, stop and report. Don't add features, tests, files, docs, or refactors that weren't asked for. If you think one would help, mention it at the end instead of doing it.
```

Sessions at `low` and `medium` will then last longer and cost more. Leave your own rules on risky or irreversible actions in place, because this text doesn't stand in for them.

**Developer:** What about our very hardest long-horizon jobs?

**Mentor:** An Opus model is the better choice for those.